The suspected-breach procedure for MCP tunnels on Claude Platform (research preview) has six ordered steps, used when the tunnel token, TLS keys or proxy host may be compromised:

1. Stop the tunnel stack.
2. Detach the upstream MCP servers.
3. Archive the tunnel.
4. Report the suspected compromise to Anthropic support.
5. Re-provision a fresh tunnel and rotate any OAuth tokens that the affected MCP servers issued.
6. Review the logs before restoring service.

Claude Enterprise has its own steps for a compromised tunnel.